**Calling the user preferences endpoint with cURL**

The Claude Compliance API user preferences endpoint (beta, Claude Enterprise only) is a GET request authenticated with a Compliance Access Key. Replace `{org_uuid}` with the organization's UUID:

```bash
curl --fail-with-body -sS \
  "https://api.anthropic.com/v1/compliance/organizations/{org_uuid}/user_preferences" \
  -H "x-api-key: $ANTHROPIC_COMPLIANCE_ACCESS_KEY" \
  -H "anthropic-version: 2026-10-21"
```

Every item in the response's `data` array has a `user` object containing `id` and `email_address`, plus `conversation_preferences` (the claude.ai instructions) and `cowork_global_instructions` (the Cowork instructions).